**The 500-requests-per-minute limit on file-related calls**

File-related API calls on the Files API are rate limited to approximately 500 requests per minute. The figure is approximate, so code shouldn't treat 500 as an exact threshold. The limit applies even though Files API operations such as uploading, listing and deleting are free. An organization that needs more throughput can request a higher limit by contacting sales at sales@anthropic.com.